# Worked example: a poster request under the canvas-design skill

Suppose a user writes, "Make me a poster about the sea at night." This walkthrough follows what the canvas-design skill, kept at `skills/canvas-design/SKILL.md` in Anthropic's anthropics/skills repository, instructs Claude to do with such a request.

**Does the skill apply?** It does. The skill exists to produce beautiful visual art as .png and .pdf documents using design philosophy, and its description lists the triggering requests: a poster, a piece of art, a design or another static piece.

**How is the request treated?** The user's words are to be taken into account and used as a foundation. They should not constrain creative freedom, so the sea at night is a starting point for the work.

**What if the user has a particular artwork in mind?** The description tells Claude to create original visual designs and never to copy existing artists' work, in order to avoid copyright violations. A known seascape therefore cannot be reproduced, and the poster has to be a new design.

**What is produced first?** Step one is a design philosophy, an aesthetic movement written out as a .md file. Claude gives the movement a name of 1-2 words, in the manner of the skill's samples "Chromatic Silence", "Metabolist Dreams" and "Brutalist Joy". It then develops the movement in 4-6 paragraphs that are concise but complete.

**What comes second?** Step two expresses the philosophy on a canvas, delivered as a .pdf or .png file.

At the end the user has a written philosophy and a finished poster. The skill restricts output to .md, .pdf and .png files, so no other file type is part of the delivery.